**Which query parameters are safe to change between paginated `GET /v1/sessions` calls in Claude Managed Agents? I figured the cursor locks the whole query.**

It locks less than that. `limit` can change from one request to the next, and so can the other filters. Two changes return a 400 error on this beta endpoint:

- Sending a `page` cursor with a different `order`. The cursor encodes the sort direction (`asc` or `desc`) of the request that produced it.
- Changing a `created_at` filter so that the cursor's position falls outside it.

The cursor is opaque, so pass the `next_page` or `prev_page` value back as you received it. When you need a different sort direction or an excluding `created_at` range, make a request without `page` and use the cursors it returns.